The error code table in the Zoom plugin's Linux troubleshooting guide lists nine Zoom Video SDK codes:

| Code | Name | Meaning |
|---|---|---|
| 0 | Success | Operation succeeded |
| 2 | Internal_Error | SDK method called from wrong thread |
| 7 | Invalid_Parameter | Wrong domain, missing PulseAudio, or missing zoomus.conf |
| 1001 | Auth_Error | Authentication failed |
| 1003 | Auth_Wrong_Token | Invalid JWT |
| 1004 | Auth_Expired_Token | JWT expired |
| 3001 | Session_Join_Failed | Failed to join |
| 3008 | Session_Need_Password | Password required |
| 3009 | Session_Password_Wrong | Wrong password |